**One of our developers is in two groups that each have their own Claude Code settings on our Enterprise plan. The settings get combined, right?**

No, they don't merge. With group-based Claude Code settings on Claude Enterprise, you rank the groups, and each member receives the whole configuration of their highest-ranked group. Suppose the developer belongs to a platform group and a data group, and you rank the platform group higher. That developer gets the platform group's configuration in full and nothing from the data group's configuration, even for a setting that only the data group defines. The ranking you choose therefore decides which single configuration applies to anyone who belongs to several groups.